**Just confirming before I roll this out: the professor still decides which new student takes which case when using the legal-clinic handoff skill, correct?**

Correct. The `/semester-handoff` skill, in the legal-clinic plugin of Anthropic's claude-for-legal repository, does not assign incoming students. The professor makes each assignment, and the skill records what it is without picking anyone.

When it maps outgoing owners to incoming owners and no incoming student is known, it marks the case "TBD — professor to assign". Those cases then appear in the Unassigned section of the cohort summary, and the professor assigns them before the next semester.